A tenant administrator in Claude for Government may sign in and find that they now belong to an organization with the User role, while still holding tenant administration. This happens at the next sign-in after a rule is added whose email domain includes the administrator's own address. The cause is the domain routing rule, which places the administrator in the mapped organization along with the other people on that domain.